**`mcpTools` isn't found when I import it from the MCP package**

*Newbie here. I assumed the functions that adapt Model Context Protocol (MCP) objects for Claude ship in `@modelcontextprotocol/sdk`. Where are they really?*

They belong to the Anthropic TypeScript SDK, under a beta helpers path:

```typescript
import {
  mcpTools,
  mcpMessages,
  mcpResourceToContent,
  mcpResourceToFile
} from "@anthropic-ai/sdk/helpers/beta/mcp";
```

These functions convert MCP types to Claude API types, which cuts the boilerplate you would otherwise write. `mcpTools` handles tools, `mcpMessages` handles prompts, and `mcpResourceToContent` and `mcpResourceToFile` handle resources. You still use `@modelcontextprotocol/sdk`, but for the MCP `Client` and its transport, which open the connection to the server.